**Q: Where do I tell Launch Radar which tracker to read? And what if ours isn't Jira, Linear or Asana?**

Edit `mcp_servers` in two files of the Launch Radar template in anthropics/claude-for-legal: `agent.yaml` and `subagents/tracker-reader.yaml`. Set the entry to the MCP URL of your tracker. If you use only one of Jira, Linear and Asana, drop the other two. A tracker outside that list takes one more step. Swap in the MCP that you do use, then update the system prompt of `tracker-reader`, the worker that reads the tracker's tickets, so that it matches the new tracker.